A task entry in the evaluation report of the Claude Cookbook recipe "Tool evaluation" (Python, published September 10, 2025) records how one agent handled one evaluation task. It opens with six fields: Prompt, Ground Truth Response (the expected answer), Actual Response (what the agent returned), Correct (a mark such as ✅), Duration in seconds, and Tool Calls. After these come two free-text parts written by the agent. Summary describes the steps it took, and Feedback gives its comments on the tools it was given.